**Cowork's "Auto" permission mode**

"Auto" is a permission mode in Cowork under which members can let Claude approve its own actions after a safety check. The mode can be enabled or disabled for an organization. In the Claude API's compliance activities feed (`GET /v1/compliance/activities`), `org_cowork_auto_mode_enabled` records that it was enabled and `org_cowork_auto_mode_disabled` records that it was disabled. With the mode disabled, members can no longer let Claude approve its own actions after a safety check.